**Common model set for failover across AWS and Google Cloud**

*Primary is Claude Platform on AWS. Fallbacks are Amazon Bedrock (bedrock-runtime) and Claude Models on Google Cloud (Anthropic managed). Which models keep adaptive thinking on all three?*

Fourteen models support adaptive thinking, in which Claude chooses per request whether to think and how much, on all three platforms:

- Claude Fable 5.2, 5.1 and 5
- Claude Opus 5.6, 5.5, 5, 4.8, 4.7 and 4.6
- Claude Sonnet 5.6, 5.5, 5 and 4.6
- Claude Haiku 5.5

Watch the API as well as the model. On bedrock-runtime, only the Messages API is listed, while the other two platforms list both the Messages API and Managed Agents. Claude Mythos models fall outside the shared set because Claude Platform on AWS lists none of them.